**`get_status`**

`get_status` is a custom, input-free tool for the lead agent in the Claude Cookbook's async subagents pattern (Anthropic Python SDK, `asyncio`). It reports each helper as active, idling, done or crashed. The handler reads `hub.status`, the name-to-status dict on the shared message hub, and returns one `name: status` line per helper. The lead's own entry is skipped, and the reply is "(none)" when no helpers exist.

```python
async def _status(block):
    return "\n".join(f"{n}: {s}" for n, s in hub.status.items() if n != "lead") or "(none)"
```